Anthropic's case study on Quillit, a Civicom product that uses Claude for qualitative market research, describes the problem that these researchers face. Conducting in-depth interviews and focus groups, then transcribing, analyzing and reporting the data, is "immensely time-consuming" for them, the case study says. It adds a second concern: critical insights risk getting buried in transcripts and notes.